Yuki is building an export tool and needs to learn what kind of value each column holds. Her table declares integers and strings, but the labels in the reply don't match the names she wrote in SQL.

In Snowflake SQL API v2 results, each entry of `rowType[]` describes one column, according to the snowflake-api skill's reference in Anthropic's claude-tag-plugins repository:

```json
{"name": "COL_A", "type": "fixed", "scale": 0, "precision": 38, "nullable": true, "length": null}
```

The `type` field groups several SQL types under one name: `fixed` covers DECIMAL/NUMBER/INT, `real` covers FLOAT/DOUBLE and `text` covers VARCHAR/STRING. The other possible values are `binary`, `boolean`, `date`, `time`, `timestamp_ltz`, `timestamp_ntz`, `timestamp_tz`, `variant`, `object`, `array`, `geography`, `geometry` and `vector`. Yuki's INT columns therefore appear as `fixed` and her STRING columns as `text`.